**Can a deferred tool double as my prompt cache breakpoint?**

*My helper function stamps `defer_loading: true` on each custom tool, then adds `cache_control` to one of them. Haven't run it yet. OK?*

The Claude API will reject that request with a 400. A single tool definition can't carry both `defer_loading: true`, which holds the tool back until the tool search tool finds it, and `cache_control`, which marks a prompt cache breakpoint. The two settings can appear in the same request, as long as they sit on different tools.

Change the helper so that it attaches `cache_control` to a non-deferred tool. One of your most frequently used tools, kept loaded without `defer_loading`, is a suitable place for the breakpoint.